`design_metrics` and `science_metrics` report a user's Claude Design and Claude Science activity on rows of the Claude API's beta List User Activity endpoint (`GET /v1/organizations/analytics/users`). In the example response, `design_metrics` contains `distinct_projects_created_count`, `distinct_projects_used_count`, `distinct_session_count` and `message_count`. `science_metrics` contains `delegation_count`, `distinct_session_count`, `message_count`, `remote_compute_job_count` and `skills_used_count`. The endpoint is available to organizations on a Claude Enterprise plan and requires an API key with the `read:analytics` scope.